Zoom QSS (Quality of Service Subscription) has five use cases in the monitoring guide of the partner-built Zoom plugin for Claude. Network monitoring tracks network quality across an organization. Troubleshooting diagnoses call quality issues in real time. Capacity planning draws on bandwidth usage patterns. SLA compliance monitors meeting quality for SLA reporting. Proactive alerts notify IT when quality degrades.